**Building an escalation timeline for storage outages. Which numbers belong on it?**

*Enterprise Frontier Safeguards (EFS, beta), Sealed Safety Data going to our own Amazon S3 bucket.*

Put three marks on it for the case where Anthropic can't write to the bucket:

- **More than about an hour:** tell your Anthropic account team at once.
- **Up to 24 hours:** this is the grace period in which requests keep working. Afterward, Anthropic might refuse requests to the workspace.
- **About 72 hours:** on Claude Platform, Anthropic deletes whatever it hasn't recovered. This clock counts from when the Sealed Safety Data was sent.

The last number doesn't carry over to Claude Platform on AWS, where the time can be shorter. On that platform, report the failure to your account team as soon as you notice it.